Sofia maintains a shell script that launches Claude Code on shared build machines. She wants every run to reason at the same level, regardless of what someone saved earlier, and in one test setup she wants no level sent at all.

The `CLAUDE_CODE_EFFORT_LEVEL` environment variable covers both needs. Set to a level name, it sets the effort level, which trades token spend against capability:

```bash
export CLAUDE_CODE_EFFORT_LEVEL=high
```

The variable comes first in the order Claude Code uses to resolve effort, ahead of in-session picks, the `--effort` flag, and settings.

To have Claude Code send no effort level, she sets the value to `auto` or to the literal word `unset`:

```bash
export CLAUDE_CODE_EFFORT_LEVEL=auto
```

The variable accepts `max` but doesn't accept `ultracode`.